Task 1 (Company Research) of the initiating-coverage skill in Anthropic's anthropics/financial-services repository defines a set of secondary sources for industry and competitive research. They are competitor websites and SEC filings, industry research reports from firms such as Gartner, Forrester and IDC, news articles and trade publications, market research reports, and LinkedIn profiles for key executives.